A controls engineer at a packaging plant is adapting Anthropic's Claude for Manufacturing plugin and wonders whether she needs a small script to reformat the result of a machine diagnosis before it goes into the morning numbers. She does not. In the plugin's `breakdown-to-next-report` skill, which chains two other skills, `breakdown-diagnosis` emits a downtime record in exactly the shape that `daily-production-report` consumes, with no transformation step in between. The shape is written down in a shared contract file, which the skill references by this relative path:

```
../../shared/contracts/downtime-record.md
```

The skill describes that file as "the shape that must not be transformed," and it calls this handoff the chain's whole risk. To see what the record looks like, she reads the contract file, since both the diagnosing skill and the reporting skill work from that one shape.